A chief product officer at a logistics software company keeps her strategy in one place, her roadmap in another and her delivery status in a third, and she wants an AI assistant that can see all of it as it stands today. The Claude marketplace lists a plugin for this at claude.com/marketplace/plugins/dragonboat. Its listing describes the Dragonboat plugin as a way to "Run agentic PDLC with Dragonboat's live operating context." Agentic PDLC, as the listing frames it, covers a chain of product work: strategy, insights, investments, products, portfolio, roadmaps, delivery and outcomes. The operating context is live, so Claude would work from what Dragonboat holds now. To start, she opens the marketplace page and selects Add to Claude. Her company needs a Dragonboat account with MCP enabled.